**Q: Is it true that a consultant's use of AI tools can put a patent at risk, and that `ip-clause-review` checks for it?**

Yes on both counts, per the `ip-clause-review` skill in Anthropic's claude-for-legal `ip-legal` plugin. The skill states that a patent filed with incorrect inventorship is unenforceable, and that inventorship is unsettled when a consultant's AI tools contribute to an inventive concept. For any agreement with patent assignment provisions covering potentially patentable work product, Claude checks for an AI-use representation, a process for determining inventorship where AI contributed, and a disclosure obligation about AI use in the inventive process. If these are absent, the skill has Claude flag the agreement and recommend: "Add an AI-use representation and inventorship protocol."